# Questions and answers about Ampolletta by GLP Labs

**Which plugin in the Claude marketplace describes itself as keeping Claude's usage limits in view?**

Ampolletta does. Its marketplace tagline is "Claude's usage limits always in view, in plain words", so the stated subject of the plugin is the limits on using Claude, shown continuously and phrased simply.

**Who makes Ampolletta, and has Anthropic checked who they are?**

The maker is GLP Labs. Ampolletta's developer tier, a label that the Claude marketplace shows on the listing, is Verified. According to the marketplace, plugins with that tier come from developers whose identity Anthropic has verified.

**What does the plugin contain?**

Exactly one component is listed for Ampolletta. Its type is hook and its name is register.tsx. Nothing else appears in the plugin's "What's included" list.

**Where is Ampolletta categorized?**

The Claude marketplace places it under Claude settings, the only category shown for it. The listing also carries an "Add to Claude" link, which opens in a new tab.

**Is the description given only in English?**

No. The tagline for GLP Labs' plugin is bilingual. Beside the English wording stands an Italian one, "I limiti di Claude sempre in vista, in parole semplici", which likewise speaks of Claude's limits staying always in view, in simple words.